**Q: I last touched Claude's code execution tool when the type was `code_execution_20250522`. That's still the only version, right?**

No, there are four. The beta Claude Messages API (`POST /v1/messages`) lists these `type` values for the code execution tool:

- `code_execution_20250522`
- `code_execution_20250825`
- `code_execution_20260120`
- `code_execution_20260521`

The version lives only in `type`. Every one of the four keeps the same fixed `name`, `"code_execution"`, which is the name the model calls the tool by and the name that shows up in `tool_use` blocks (the content blocks holding the model's tool calls). Moving from your version to another one means changing `type` and leaving `name` alone:

```json
{"type": "code_execution_20260521", "name": "code_execution"}
```